The chief information officer of a hospital group has two projects in mind. One is giving staff an AI assistant for daily work, and the other is having developers build Claude into an in-house application. She asks whether HIPAA readiness applies to just one route or to both. Anthropic's answer is both: HIPAA-ready options exist for the Claude Platform and for Claude Enterprise. Claude Enterprise is the workforce product, giving employees Chat, Claude Cowork, Claude Code, and company connectors, so it matches the first project. The Claude Platform provides access to the Claude API for building applications and agents, which matches the second. Each route involves a BAA (Business Associate Agreement), with terms that Anthropic describes separately for the two products.